**Comparing Text Levels on a Pitch Deck Slide**

The file formatting-standards.md belongs to the pitch-deck skill of the Pitch Agent plugin in Anthropic's anthropics/financial-services repository on GitHub. It offers general PowerPoint formatting guidance for pitch decks and presents it as best practices to adapt to whichever template is in use. Its font sizes, given in points (pt), are typical ranges that should be adjusted to the template's specifications.

| Element | Typical size (pt) | Style |
|---|---|---|
| Slide title | 40-48 | Bold |
| Subtitle/definition | 18-22 | Bold |
| Section headers | 14-16 | Regular |
| Body text/bullets | 12-14 | Regular |
| Table headers | 10-12 | Bold |
| Table body | 9-11 | Regular |
| Footnotes | 8-9 | Italic |

Three of the seven elements are bold: the slide title, the subtitle or definition, and table headers. Section headers, body text and table body text are regular. Footnotes are the smallest text and the only element set in italic. Several neighboring ranges meet: section headers and body text share 14 pt, body text and table headers share 12 pt, and table body and footnotes share 9 pt.

Inside a table, two rows are set apart by more than size. The header row has bold text, a shaded background in the template's brand color, and a contrasting text color for readability. The summary or total row is also bold, but it is marked by a heavier top border that acts as a separator line and by distinct background shading. For the rows in between, light shading on alternate rows improves readability and is optional.